Gareth, a finance manager whose company has negotiated a discount with Anthropic, asks whether a spending cap on an agent session is measured against the discounted price, and whether every Claude Managed Agents deployment has such a cap.

In the `anthropic_beta_deployments` data source of the Anthropic Terraform provider, each deployment's `budget` is a spend ceiling stamped onto each session created from that deployment. It is absent when no budget is set, so not every deployment has one. Inside it, `limit.max_list_cost` is the maximum list cost the session may accrue. List price is used regardless of any negotiated discount, which means the cap fires at or before the actual charge. For Gareth, the ceiling is counted per session and at list price, not at his discounted rate. The `max_list_cost` value holds an `amount` in minor currency units and a `currency` code.